# Spot the error: three deployment notes for the Anthropic Python SDK

Each note below was written for a Python service that calls Claude, and each contains a mistake.

**Note A.** "Target: Claude Platform on AWS. Install `anthropic[bedrock]` and import `AnthropicBedrock`."

*The error:* this mixes up two offerings. The `bedrock` extra and the classes `AnthropicBedrock` and `AnthropicBedrockMantle` belong to Amazon Bedrock. Claude Platform on AWS uses `pip install "anthropic[aws]"` and the `AnthropicAWS` client, which is in beta. Give it a workspace ID through the `workspace_id` constructor argument or the `ANTHROPIC_AWS_WORKSPACE_ID` environment variable.

**Note B.** "Target: Claude Models on Google Cloud (Anthropic managed). Install `anthropic[vertex]` and import `AnthropicVertex`."

*The error:* that pair serves the other offering, Claude Models on Google Cloud (Google managed). The Anthropic managed offering needs `pip install "anthropic[google_cloud]"` and `AnthropicGoogleCloud`. This client is also in beta, and its workspace ID comes from `workspace_id` or from `ANTHROPIC_GOOGLE_CLOUD_WORKSPACE_ID`.

**Note C.** "Target: our test server, reached through a proxy with the `Anthropic` client. A custom server address and a proxy can't be combined, so pick one."

*The error:* the two settings work together. The address goes in `base_url`, and the proxy goes on `DefaultHttpxClient`, the SDK's customizable HTTP client class. Both classes are imported from `anthropic`:

```python
from anthropic import Anthropic, DefaultHttpxClient

client = Anthropic(
    base_url="http://my.test.server.example.com:8083",
    http_client=DefaultHttpxClient(
        proxy="http://my.test.proxy.example.com",
    ),
)
```

The address can also be supplied by the environment in place of the `base_url` argument:

```bash
export ANTHROPIC_BASE_URL="http://my.test.server.example.com:8083"
```